During code review of a marathon-coaching chatbot, a colleague flags one function. The Python app has just turned on automatic server-side summarizing for its long conversations with `claude-opus-5-6`, yet it still pulls the text out of each reply and saves only that text to the history.

The feature is compaction, a beta of the Claude API (`compact-2026-01-12`) on Fable / Mythos 5/5.1/5.2, Opus 4.6+ and Sonnet 4.6+. When it runs, at 150K input tokens by default, the response contains a `compaction` block that must be passed back on subsequent requests. Saving only the text drops that block. The fix is to store the whole content list and extract text separately for display:

```python
# History: keep every block, including compaction blocks
messages.append({"role": "assistant", "content": response.content})

# Display: text only
reply = next(block.text for block in response.content if block.type == "text")
```